**Is `high` the top of the effort scale?**

It is not: two levels, `xhigh` and then `max`, sit above `high`, and two, `medium` and `low`, sit below it. These five strings are what the Claude API accepts for effort, the setting that controls thinking depth on models such as Claude Opus 5.6. A request supplies its choice in the parameter `output_config.effort`, written in the TypeScript SDK as:

```typescript
output_config: { effort: "xhigh" },
```